**Matching a Managed Agents need to a C# SDK release**

To detect that a Managed Agents session went idle on a refusal, a C# app reads the refusal stop reason and `stop_details` on the session idle event, which the Anthropic C# SDK introduced on 2026-09-30 in 12.52.0. Repository error types for session errors date from that release too. Filtering threads by status, configuring multiple agents and using workflows followed on 2026-10-09 in 12.55.0. An agent's execution identity arrived on 2026-10-14 in 12.56.0, as `execution_identity`.